**Who the Anthropic prompt generator is for**

Anthropic's prompt generator, introduced in the Anthropic Console on May 20, 2024, has Claude turn a task description into a prompt template. Anthropic designed it for two groups of users: it helps people who are new to prompt engineering, and it saves time for experienced prompt engineers. Results are best when the user supplies detailed information about the task and about the output formatting they want.